**Parallelization in multi-agent systems**

Parallelization, running several agents at the same time on parts of a task, mainly buys thoroughness and not speed, according to Anthropic's article "Building multi-agent systems: When and how to use them" (January 23, 2026). Parallel agents can cover more of a large information space, or more angles of a complex question, than a single agent working within its context limits. Running the work in parallel is faster than running that same work sequentially. Still, multi-agent systems often take longer overall than single-agent systems because total computation rises, and they use more tokens.